monday appears in the Claude Marketplace under the label "AI Workspace", with the tag "Powered by Claude". The listing sums up the product in a single line: "Plan, run, and deliver every team’s work, with AI and agents that drive business results." That line names three stages of work, which are planning, running and delivering, and it credits both AI and agents with producing business results. The wording is the listing's own description of monday.